**How to configure risk detection in the settings file**

On a self-hosted Claude Managed Agents server, risk detection (the feature that reviews agent sessions and flags risky ones) is configured in the server's settings file.

1. Turn each dotted key into nesting. Every dot is one level, so `risk_detection.retention_age` becomes the key `retention_age` inside `risk_detection`.
2. Reuse sections. When the file already has a section with that name, add the key there.
3. On Docker Compose and Kubernetes, write the settings in the file and not as environment variables. On Kubernetes, they belong under `config` in your existing `server` block.
4. Apply the change after each edit.

Three keys are involved:

| Key | Environment variable | Default |
| --- | --- | --- |
| `risk_detection.serve` | `CMA_RISK_DETECTION__SERVE` | On if the server can run it |
| `risk_detection.retention_age` | `CMA_RISK_DETECTION__RETENTION_AGE` | None |
| `console.timezone` | `CMA_CONSOLE__TIMEZONE` | `UTC` |

`serve` decides whether the server offers risk detection, and `false` switches it off. `retention_age` is how long reviews and past checks are kept. Without a value nothing is deleted, and a review remains in your database even after its session is deleted. `timezone` takes an IANA time zone, which applies to the daily check and to the times shown in emails.

This nesting offers the feature and keeps reviews for `672h`:

```yaml
risk_detection:
  serve: true
  retention_age: 672h
console:
  timezone: UTC
```

The first check begins when an administrator turns risk detection on. After that, it runs every day, by default at 6:00 AM UTC, and only one check runs at a time.